**Locating dosing, interim analysis and stratification details**

Stratification by factors such as sex, race/ethnicity, age or dose is detailed in Section 9.4.7, Sub-Group Analyses; a planned interim analysis in Section 9.4.6, Planned Interim Analysis; and dose escalation or dose-ranging in Section 6.1.2, Dosing and Administration. All three pointers come from Section 4.1, Overall Design, which notes any interim analysis and identifies planned stratifications, in `FDA-Clinical-Protocol-Template.md` of the anthropics/healthcare clinical-trial-protocol skill.